**Q: I assumed the model lookup in the Claude API only takes a full model ID and rejects aliases. Right?**

That assumption is mistaken. In the Claude API's beta Get a Model endpoint, `GET /v1/models/{model_id}`, the path parameter `model_id` is a string that may hold either a model identifier or a model alias. Both forms go in the same position in the URL:

```bash
curl https://api.anthropic.com/v1/models/$MODEL_ID \
    -H 'anthropic-version: 2026-10-21' \
    -H "Authorization: Bearer $ANTHROPIC_API_KEY"
```

Set `MODEL_ID` to whichever you have. Accepting aliases is what lets you use this endpoint to resolve an alias to its model ID, instead of having to convert it before you call.